**`pause_turn` handling by SDK version**

`pause_turn` is a Claude API `stop_reason` that appears when a server-side tool hits its iteration limit and the turn has to be continued. How the beta Python tool runner, `client.beta.messages.tool_runner(...)`, treats it depends on the installed `anthropic` package. Starting with 1.1.0 the runner resumes the paused turn without help from the application. Releases before 1.1.0 lack this behavior.